**Our IT lead asked me which connectors each Claude Enterprise custom role can touch. Fetching a role gives me a name but nothing about access. Where does that information live?**

It has its own endpoint in the Admin API: `GET /v1/organizations/rbac_roles/{rbac_role_id}/permissions`. Call it with an Enterprise Admin API key that has the `read:members` scope.

What comes back is a list of `rbac_role_permission` rows. Every row pairs a `resource`, the thing the permission applies to, with an `action`, what the role is granted on it. A resource is one of five kinds:

- the organization's product features
- a connector tool
- a connector OAuth scope
- one connector
- every connector

Four of those five concern connectors, so for your lead's question look at all four, including a row that applies to every connector.